**Allow Auto mode (`autoModeEnabled`) during a Claude Desktop migration**

**Allow Auto mode**, whose configuration key is `autoModeEnabled`, sits on the **Capabilities** page of the Enterprise Admin Console. Turning it off before users sign in, both there and in any permission policy that turns it on, stops migrated Claude Desktop scheduled tasks from starting in Auto mode unprompted. Without that change, a scheduled task that was turned on and arrives on **Auto** runs in that mode at its next scheduled time, and the user isn't asked first. The setting is broad: switching it off disables Auto mode for every session and task.